# Questions about changing federation resources after the first apply

These answers concern the Anthropic Terraform provider on the Claude API. In Workload Identity Federation, an issuer is the origin of identity tokens, a service account is the identity a workload assumes, and a rule links them.

**Can I rename a service account that a rule points to?**

Yes, with preparation. A new `name` replaces the account, and the API refuses to archive the old one as long as a federation rule still targets it. Give the resource a lifecycle setting so that the replacement is created first:

```hcl
resource "anthropic_service_account" "ci" {
  name = "research-ci"

  lifecycle {
    create_before_destroy = true
  }
}
```

**Another team set up a GitHub Actions issuer last quarter. Do I add my own?**

No. Bring the existing issuer under Terraform by importing it, and give the resource's `name` argument the name that the issuer already carries.

**After the import, can Terraform edit that issuer?**

That depends on the rules behind it. When the issuer backs a rule whose scope is `org:admin`, make every later change to the issuer in the Claude Console.

**I now want a pipeline to manage organization resources. What has to be different?**

Two things must both hold. The federation rule in the pipeline's profile grants `org:admin`, and the service account it targets has `organization_role` set to `admin`. The account above omits that argument and gets the default, `developer`, which falls short. The `org:admin` rule itself is created in the Claude Console.